Picture an owner of a Claude Enterprise organization, one that manages Claude Tag through the beta Claude Tag API, being refused repeatedly. She cannot switch Claude on or off, alter setting values like the model or instructions, or attach or detach a Claude Tag Bundle (an object granting access to things such as repositories). Setting up or removing a channel in claude.ai's administrative settings fails, and so does disconnecting a Slack workspace in claude.ai. Apart from some exceptions, claude.ai and Slack refuse these changes from any person while Claude Tag read-only mode is on.